# Incident Review Exercise: A Gateway Placed in Front of an Inference Hooks Server

This is a hypothetical incident. A Claude Enterprise organization runs an AI security server for Inference hooks: the HTTPS service that Anthropic sends governed requests to and that answers with a verdict. The team then adds a web gateway with default settings, and verdicts stop taking effect.

**What the protocol expects.** Allow and deny both travel as HTTP 200 with a JSON body. The required `action` field tells them apart. `{"action": "allow"}` lets inference or a file proceed, and `{"action": "deny"}` rejects it, optionally with `deny_reason` and `reference_id`.

**Findings**

| Gateway behavior | Why it broke the exchange |
| --- | --- |
| Compressed all JSON responses | The verdict body must be uncompressed. |
| Redirected `/verdict` to `/verdict/` | Anthropic does not follow redirects, and a redirect is a non-200 status. |
| Turned denies into HTTP 403 | A non-200 response counts as a failure and never as a deny. |
| Rewrote `deny` to `block` | Any `action` other than `allow` or `deny` is a failure. |
| Set a session cookie to track callers | Cookies are ignored. |
| Appended a long debug trace | Anthropic reads at most 64 KiB of the body. |

**Impact.** Every response that was not HTTP 200 with a parseable verdict became a webhook failure. For those requests the server's decision played no part. The organization's failure handling setting determined whether each one was blocked or proceeded without inspection.

**Fixes.** The team disables compression and redirects on the route, passes the status and `action` through untouched, and trims the trace. A short diagnostic field can stay in the body, because unknown fields in a verdict are ignored.